**What pass rate does an MCP SDK need for each tier?**

A Model Context Protocol (MCP) SDK has to pass 80% of the conformance tests to satisfy the Tier 2 pass-rate requirement, and all of them, 100%, for Tier 1. Those thresholds belong to SEP-1730, known as SDK Tiering. SEP-2484, created on 2026-03-27, cites them when explaining why the conformance suite must keep pace with the specification.